**Keyboard shortcuts for Home, lock, volume and rotate in Claude Code Desktop's simulator?**

For a simulated iPhone or iPad, the iOS Simulator pane (public beta, macOS) presses hardware buttons with the same shortcuts as Apple's Simulator app:

- Home: **Cmd+Shift+H**
- Lock: **Cmd+L**
- Volume: **Cmd+Up Arrow** and **Cmd+Down Arrow**

To rotate the device, press **Cmd+Right Arrow** or click the pane's rotate button. Either one turns the iPhone or iPad a quarter turn clockwise. These controls are there for you while Claude works or between tasks, but wait while the pane shows the **Claude is using this device** badge, because you and Claude share the device.